**Four mistaken assumptions about implementing Claude's bash tool**

Each belief below leads to a fragile integration of `bash_20250124`, the Claude API tool in which Claude names shell commands and your application executes them in its own persistent session.

**"The commands come from Claude, so they can be trusted."** Your application runs whatever is requested, which makes each command untrusted input. Put the session in an isolated environment, a container or virtual machine for example, and run it as the least-privileged user able to do the job.

**"A list of forbidden commands is enough."** Validate commands before running them, but with an allowlist of permitted commands. A blocklist lets through anything it didn't foresee. Even the allowlist is a control layered on top of isolation.

**"Giving up on waiting handles a timeout."** The hung processes must also be killed. A Python `execute_with_timeout(session, command, timeout=30)` submits the session's `execute_command` method to `concurrent.futures.ThreadPoolExecutor(max_workers=1)`, calls `future.result(timeout=timeout)`, and cleans up like this:

```python
except concurrent.futures.TimeoutError:
    os.killpg(session.process.pid, signal.SIGKILL)
    session.restart()
    return f"Error: command did not finish within {timeout} seconds"
```

The `killpg` call targets the process group: the shell plus all processes that the command started.

**"Long output can be sent as it is."** The API doesn't truncate tool results, and it rejects an oversized request. Cut output down in your application to avoid token limit issues. A helper such as `truncate_output(output, max_lines=100)` splits the text into `lines`, retains the first 100, and appends `... Output truncated ({len(lines)} total lines) ...`.